An ID like `vlt_abc123` identifies a vault, which in Claude Managed Agents (beta) contains the credentials for an MCP server URL that an agent has declared. To use those credentials, pass the ID when you create the session. It goes inside square brackets even when there is one vault, because the field is an array. That field is `vault_ids`:

```bash
curl -X POST https://api.anthropic.com/v1/sessions \
  -H "Content-Type: application/json" \
  -H "x-api-key: $ANTHROPIC_API_KEY" \
  -H "anthropic-version: 2026-10-21" \
  -H "anthropic-beta: managed-agents-2026-04-01" \
  -d '{
    "agent": "agent_abc123",
    "environment_id": "env_abc123",
    "async_tools": { "type": "enabled" },
    "vault_ids": ["vlt_abc123"]
  }'
```